When a question in a Claude chat depends on code stored in GitHub, the relevant files and folders can be attached to that conversation through a file browser. Sending the message is the moment at which Claude accesses and processes the selection. The path begins at the "+" button in the chat interface's lower left corner, and the entry to pick in the drop-down is "Add from GitHub". This is part of Claude's GitHub integration and requires GitHub authentication.